Twelve bars, twelve cheerful shades: a bakery chain's owner built a chart of sales by store, and nobody at the meeting noticed that one store had pulled far ahead. Two color principles in the data-visualization skill of Anthropic's Data Analyst plugin address this. The first is to use color purposefully: "Color should encode data, not decorate." A separate shade for every store is decoration when the shades tell the reader nothing about the numbers. The second principle is to highlight the story: "Use a bright accent color for the key insight; grey everything else." Applied to the owner's chart, the leading store gets one bright accent color and the other eleven bars turn grey. Color then marks the finding that the chart was made to show.